The sole IT person at an architecture studio already points Claude Desktop on third-party (3P) at an OpenTelemetry Collector on an office server. She wants plain files on that server so she can study usage at year's end.

The file exporter, part of the collector's contrib distribution, does this. She creates `/var/log/claude-otlp`, lets the collector's account write to it, and adds this configuration, filling in `<days>`:

```yaml
exporters:
  file/claude:
    path: /var/log/claude-otlp/logs.jsonl
    # Without rotation, the collector empties the file each time it starts.
    rotation:
      max_megabytes: 100  # start a new file at this size
      max_backups: 0      # no limit on the number of earlier files
      max_days: <days>    # delete earlier files after this many days
service:
  pipelines:
    logs:
      receivers: [otlp]
      exporters: [file/claude]  # plus your existing exporters
```

Then she restarts the collector. Only the collector's account and the people who analyze the files should be able to open the folder, because the records identify users and, with content capture on, hold what people type and what Claude answers. The files include logs from any other application that feeds the pipeline.